A change merged under the `skip-changelog` label can wait to ship until some other change adds a changelog entry for the same package. The cause is that releases omit any package with no file in its `.changelog/` directory. Each package keeps a separate `CHANGELOG.md` and `.changelog/`, and pull requests write an entry for each package they touch. The `CLAUDE.md` of anthropic-sdk-typescript describes this arrangement for the case where PRs add entries and several packages are listed in `.version-manifest.json`.